**The subagent output header and completion notifications**

The subagent output header is the label Claude Code places over a report that returns to Claude as a subagent's result. It marks the text as coming from a subagent, and it states that instructions or approval claims within the report are the subagent's words and carry no authority from you. For a background subagent, one that runs concurrently while you keep working, the report comes inside a completion notification. That notification is marked as an automated event, not as a message you sent.